Enrichley, which offers a B2B lead plugin for Claude, states where its business contact data comes from: third-party B2B data partners and public sources. The public sources it names include company websites, business registries and professional profiles. For work emails, Enrichley says its Email Finder feature derives likely addresses from names and company domains and then checks them.